**Q: I assume I have to restart after changing who's allowed in the Claude Code iMessage plugin, like most servers that load config once?**

Normally you don't. The Claude Code iMessage channel plugin keeps all of its access state in `~/.claude/channels/imessage/access.json`, and the `/imessage:access` skill commands work by editing that file. The server re-reads the file on every inbound message, so a change takes effect without a restart.

One setting turns this off. With `IMESSAGE_ACCESS_MODE=static` set, the config is pinned to whatever was on disk at boot, and the running server keeps using that version rather than later edits.